**Q: I'm writing a thin wrapper around the Anthropic Go SDK for our platform team. What are the calls to create, read and modify an organization's service accounts?**

Those three operations are `New`, `Get` and `Update` on `client.Organization.ServiceAccounts`, and every one of them returns `*anthropic.ServiceAccount` with an `error`.

- `New` sends POST /v1/organizations/service_accounts and takes `anthropic.OrganizationServiceAccountNewParams`.
- `Get` sends GET /v1/organizations/service_accounts/{service_account_id} and takes just the ID.
- `Update` sends POST /v1/organizations/service_accounts/{service_account_id} and takes the ID plus `anthropic.OrganizationServiceAccountUpdateParams`.

```go
// client is your SDK client; ctx is a context.Context.
var newBody anthropic.OrganizationServiceAccountNewParams // fill in before calling
created, err := client.Organization.ServiceAccounts.New(ctx, newBody)

found, err := client.Organization.ServiceAccounts.Get(ctx, serviceAccountID)

var updBody anthropic.OrganizationServiceAccountUpdateParams // fill in before calling
updated, err := client.Organization.ServiceAccounts.Update(ctx, serviceAccountID, updBody)
```

Creation and modification both use POST; the ID in the path is what separates them.